`session.usage` is a Claude Managed Agents (beta) session event that gives a snapshot of cumulative usage and tracked list cost. It carries the usage totals for the session, so its figures are accumulated amounts. A session that has a budget also gets that budget included in the event.